A stray action or a direct attack can damage the system where Claude holds the mouse and keyboard, and open internet access can put malicious content in front of it. Restricting the network to an allowlist of domains addresses the content problem. Giving the desktop its own minimally privileged container or virtual machine addresses the system problem. Both are precautions Anthropic suggests for the computer use tool on Claude Platform.